# How Zoom's Main REST API Rate Limits Scale by Account Type

The Zoom Plugin is a partner-built Claude plugin for planning, building and debugging Zoom integrations, kept in Anthropic's knowledge-work-plugins GitHub repository. One of its files is a reference on REST API rate limits. It explains that Zoom APIs enforce rate limits to ensure fair usage, and that a limit depends on two things: the category of the endpoint being called and the type of account making the call. The limits are also shared across all apps on an account, so two integrations on one account draw on the same allowance.

The main REST API has four categories, named Light, Medium, Heavy and Resource-Intensive, and three account types.

**Free accounts** carry a rate and a daily cap in every category. Light endpoints allow 4 requests per second and 6,000 per day. Medium endpoints allow 2 per second and 2,000 per day, and Heavy endpoints allow 1 per second and 1,000 per day. Resource-Intensive endpoints are counted by the minute, at 10 per minute and 30,000 per day.

**Pro accounts** get 30 requests per second for Light, 20 per second for Medium, 10 per second for Heavy and 10 per minute for Resource-Intensive. Heavy and Resource-Intensive requests count together against one daily limit of 30,000.

**Business+ accounts** have the highest rates: 80 per second for Light, 60 per second for Medium, 40 per second for Heavy and 20 per minute for Resource-Intensive. Their combined daily limit for Heavy and Resource-Intensive requests is 60,000.

Free and Pro accounts have the same Resource-Intensive rate of 10 per minute, and only Business+ raises it.